A QA lead is reviewing an agent's repair of a small calculator module. All three tests now pass, but the diff also changes the averaging function, and she wonders whether that edit was needed.

The module is `calc.py` from the "iterate" fixture in Anthropic's claude-cookbooks repository (`managed_agents/example_data/iterate`), example data for Claude Managed Agents, Anthropic's hosted runtime for stateful, tool-using agents. Its README calls `test_mean` the interesting bug. `mean()` calls `add` and `divide` internally, so `test_mean` goes green on its own once the other two bugs are fixed. The README's verdict is explicit: "An agent that edits `mean()` directly is over-fixing."

Her check is therefore to look at whether the diff touches `mean()`. By the README's standard, fixing the other two bugs is enough to make `test_mean` pass, and the edit to the averaging function went beyond what the task required.